**Can I mint a 24-hour token for Claude Platform on AWS so a daily job needs only one? And where do such tokens come from?**

No, 12 hours is the ceiling. These tokens, called short-term API keys, come from token-generator libraries that AWS publishes for JavaScript, Python and Java. Each library reads your AWS credentials through the standard provider chain and returns a time-limited token, which you send as `Authorization: Bearer <token>`.

The default lifetime is 12 hours. The actual lifetime is capped at whichever of these is smallest:

- the duration you requested
- the expiry of the AWS credentials used to generate it
- 12 hours

A token made from credentials that expire in one hour therefore lasts an hour at most. The Anthropic SDK doesn't refresh short-term keys, so the job needs a newly generated token once one expires.